**Setup of the Claude Cookbook transcription notebook**

The Claude Cookbook notebook "How to transcribe documents with Claude" (published March 3, 2024) begins by installing two packages, `anthropic` (the Anthropic Python SDK) and `IPython`. It then imports `base64` and the `Anthropic` class, creates a client, and stores the model name in a constant.

```python
%pip install anthropic IPython

import base64
from anthropic import Anthropic

client = Anthropic()
MODEL_NAME = "claude-opus-5-5"
```

Every later example in the notebook reuses `client` and `MODEL_NAME` when it sends an image to Claude.